**I uploaded some files and kicked off batch jobs from code, and now I'd like to look at them in a browser. Possible with Claude Platform on AWS?**

Yes, in the Claude Console at `platform.claude.com`. Open **Files** to view and manage what you uploaded, and **Batches** to view and manage batch processing jobs. A third page, **Skills**, does the same for Agent Skills. All three pages get their data through the AWS gateway, meaning that the IAM actions for Claude Platform on AWS govern access to them. What you can see or change there follows the IAM permissions of the principal you signed in with. Files, batches, and Skills also roll up by workspace, and each workspace belongs to one AWS region.